The `customize` skill of the commercial-legal plugin, part of Anthropic's claude-for-legal repository, lists in its description the user phrases that call for it. It is meant to be used when someone says "change my [thing]", "update my profile", "edit my playbook", "tune my config", or "customize". Each of these signals a wish to adjust the commercial contracts practice profile, the stored record of how the team works, rather than to rebuild it from the cold-start interview.